**Shortening the silence before the first word**

Players of a text adventure type a command and sometimes see nothing for a long moment before Claude begins narrating. The developer is happy with total reply time and only wants words on screen sooner.

The measure here is time to first visible output. On the Claude API, some models accept, at some effort levels, a setting that turns off only up-front thinking, meaning the reasoning done before the reply begins. Other models reject it.

This lever helps only where replies would otherwise open with a long think. The developer should first check recorded replies: if narration for commands such as "go north" already starts with little or no thinking, the setting has nothing to remove there. Where long opening thinks are common, it is worth testing on the eval, because it can cost quality too.